Diego, an infrastructure engineer at a game studio, set the allowed outbound host list for Claude Desktop to empty. He then watched a shell command from a coding session on a Windows workstation reach an outside server anyway.

This is a known gap under the Locked down security profile for Claude Desktop on third-party (3P), the example configuration for air-gapped or maximally restricted environments, which sets `allowedEgressHosts` to `[]`. Code sessions run shell commands unsandboxed on two kinds of device: Windows, and Linux without Claude Code's sandbox dependencies. On those devices the commands can reach any host that the network allows.

To prevent that, Diego turns off Code on those devices. He lists the studio's Windows workstations and any Linux machines that lack Claude Code's sandbox dependencies, and turns off Code for each of them.